`batch.processingStatus()` returns an instance of a class in the Anthropic Java SDK, which matters when testing whether a Claude Message Batches API batch is finished. Because the value is not a Java enum, the comparison is made with `equals` against `MessageBatch.ProcessingStatus.ENDED`. Here `batch` is a `MessageBatch`:

```java
boolean finished = batch.processingStatus().equals(MessageBatch.ProcessingStatus.ENDED);
```